**Turning off or relocating a Claude Approvals organization policy**

Stopping organization-wide Claude Approvals rules, or reading them from a different config repository, is done in Claude's admin settings. Someone with either an Owner role or the Claude Ship Admin permission can switch **Organization policy** off, while choosing a new **Config repository** needs an Owner. Both controls appear after clicking **Edit** on the row for the GitHub organization. That row is on the **Claude Ship** page under **Organization settings**, at claude.ai/admin-settings/claude-ship.